**Q: Got a 400 from the Claude Tag credential update call. Where's the specific reason, and what values should my error handler expect?**

Read `error.details.error_code` in the response body. For HTTP status 400, the Claude API's beta Update Bundle Credential endpoint lists nine codes:

- `bundle_attachment_not_supported`
- `bundle_on_call`
- `cmek_not_ruled_out`
- `cmek_operation_unsupported`
- `credential_auth_required`
- `credential_host_not_allowed`
- `credential_host_restricted`
- `credential_limit_exceeded`
- `credential_read_only`

The endpoint can also return the Claude API's general HTTP errors, so give your handler a fallback for responses outside this list. If any field in the update is refused, no field is stored.